Priya, a data engineer, wrote her own short list of actions that Claude Code should refuse while it works in auto mode, and saved it in her user settings. She meant it as the complete list. After an update, she finds the built-in rules in force alongside her own.

This follows from Claude Code 2.1.359 (January 5, 2027), which changed the auto mode `soft_deny` and `hard_deny` lists. When these lists sit in user settings, they began adding to the built-in rules instead of replacing them, so Priya's entries and the built-in ones apply together.

If extending the defaults is all she wants, her user settings are the right place and nothing has to move. To replace the built-in rules with her own lists, she has two routes: supply the lists through the `--settings` option, or have them placed in managed settings.